Keeping student data safe while working with AI tools is something educators are quizzed on before they can earn a completion badge in Claude Academy's pK–12 course. A teacher preparing for the last assessment should therefore review that subject. It is one of the topics in the final quiz of AI Fluency for pK–12 Educators.